# Worked Example: Adding Customized Ads to an Existing Meta Campaign with QuickDesign

A user already has a Meta campaign and wants to add ads from QuickDesign designs, each with its own caption. The `quickdesign meta` commands of the QuickDesign CLI handle this in three stages.

First come the ids of the destination. One command lists the account's campaigns, and a second lists the ad sets inside the chosen campaign.

```bash
quickdesign meta campaigns --account act_X --human
quickdesign meta adsets --campaign <campaignId> --human
```

The campaign id goes to `quickdesign meta publish` as `--campaign-id <id>`. Adding `--adset-id <id>` is optional and targets a particular ad set.

Next, the user writes `ads.json` for per-design customization. It is a JSON array with one object per design, and each object has the fields `design_id`, `caption`, `headline`, `cta_type` and `target_url`.

```
[{"design_id":1234,"caption":"…","headline":"…","cta_type":"SHOP_NOW","target_url":"…"}, …]
```

The file is passed with `--designs-json ./ads.json`. Every design id in it has to belong to the logged-in user, because ids owned by anyone else are rejected with a 403. If design 1234 is a video, it needs a thumbnail, and the QuickDesign backend resolves one automatically from the design row.

Finally, the user follows the publish job:

```bash
quickdesign meta publish-status <jobId> --watch --human
```

Adding `--wait` to the publish command would do the same tracking inline. Each task in the job passes through `pending → uploading_media → creating_adset → creating_ad → completed | failed`. The job is terminal once `completed_tasks + failed_tasks === total_tasks`, so a finished job can include failures. Any failed task carries an `error_message`.